Beekeepers ask a hive-management app questions from the field, often pocketing the phone before the reply arrives. After a refusal, the app waits for the user to tap "retry", softens the wording of the question, and sends it to whichever Claude model is cheapest.

All three habits clash with fallback credit, the Messages API beta whose token stops a retry from paying to cache the conversation again. To redeem the token from the refusal's `stop_details`, the retry must:

1. Be sent within 5 minutes of the refusal.
2. Be the same request, repeating the prompt, tools and thinking blocks exactly.
3. Go to a permitted fallback model.

The app should therefore retry promptly, leave the question unedited, and choose only from permitted fallback models. Both requests carry the `fallback-credit-2026-07-01` beta. By default, a token that fails returns a 400 error.